**Can I stop traces going to a Claude API telemetry destination without losing how I configured it?**

Yes. Each Claude API telemetry destination, meaning an OpenTelemetry endpoint registered for your organization, has a `traces.enabled` boolean that controls whether it receives traces. A destination whose `traces.enabled` is false keeps its other settings, so you don't have to enter them again.

The value defaults to true when you create a destination with `POST /v1/organizations/telemetry_destinations`, and it cannot be null. This request body creates a destination that covers every workspace but doesn't receive traces:

```json
{
  "endpoint_url": "https://gateway.example.com",
  "workspaces": { "type": "all" },
  "traces": { "enabled": false }
}
```